**Update Workspace Member: what goes in the URL?**

*Claude API. Do I identify the person by email address, or some other way?*

By ID. The Update Workspace Member endpoint of the Claude API, which sets a new workspace role for a user, takes two path parameters, and both are strings:

- `workspace_id` is the ID of the Workspace.
- `user_id` is the ID of the User.

They fill the two placeholders in `POST /v1/organizations/workspaces/{workspace_id}/members/{user_id}`. With sample IDs, the path reads:

```
/v1/organizations/workspaces/wrkspc_01AbCdEfGhJkLmNpQrStUvWx/members/user_01WxYzAbCdEfGhJkMnPqRsTu
```

The workspace ID comes first, after `workspaces/`, and the user ID comes last, after `members/`. Neither one is a body parameter; the body carries the new role.